**Q: My Claude Code status line showed a spend limit percentage over 100. I assumed it maxed out at 100, so is that a bug? Also, what format is the reset time?**

It isn't a bug. In the `rate_limits.spend_limit` object, which Claude Code v2.1.251 or later provides behind a Claude apps gateway with spend limits, `used_percentage` ranges from 0 to 100 and climbs past 100 once you exceed the limit. If you draw a bar from it, allow for those larger values.

`resets_at` is a Unix epoch timestamp in seconds marking when the limit's period resets, for example `1740787200`. Both fields arrive with every response, so whenever `spend_limit` itself is present you can count on `used_percentage` and `resets_at` being there.